**Q: I'm guessing people mostly use the Claude agents in Notion as a chat assistant, typing questions and getting answers back. Is that how it played out?**

A: No, chat turned out to be the smaller share. Three weeks after Notion launched External Agents, its feature built on Claude Managed Agents, 90% of the turns with Claude were automations rather than direct chat, according to Notion product manager Eric Liu. Those automations were triggered by a Notion page, a Slack message or a scheduled run. Liu said the wrapper Notion built around Claude for automations was what resonated with customers. In Notion's top workspaces, he said, three or four agents were running dozens of threads per day in multiplayer workflows, mainly through automations.